**Is a connector limited to one app on Claude's Artifacts page?**

*We have a few separate MCP Apps behind one remote connector. I figured Claude allows one entry point per connector, so do we need to split it up?*

You don't need to split it. One connector can mark several tools as global entry points, the mark that lets Claude list an MCP App on the Artifacts page, and Claude can list one app per marked tool.

There is a caveat when you mark many tools on the same connector: some of its apps may not receive a tile on the Artifacts page, even when they satisfy every condition for being shown. A missing tile in that situation doesn't necessarily mean that the tool's `_meta` is wrong.